Mei has just taken over operations for a publishing startup's Claude API organization. She wants to see which outside keys her predecessor set up, then look closely at one of them. The Claude API External Keys endpoints have two read operations for this. List External Keys returns the external key configs in the caller's organization:

```
GET /v1/organizations/external_keys
```

Get External Key retrieves a single external key config in the caller's organization by its ID:

```
GET /v1/organizations/external_keys/{external_key_id}
```

Both use the **GET** method, and both are scoped to the organization of whoever makes the call. Mei starts with the list for an overview, and when she wants one particular config she puts its ID in place of `{external_key_id}`.